Somewhat sloppy test automation was tolerable in some cases at Spotify for as long as a team could inspect every pull request touching its code. Niklas Gustavsson told Boris Cherny that this held in the period before fleet management, Spotify's system for automating code changes, when no change was merged without the responsible team being involved. The arrangement grew out of dividing the code base into many thousands of components and giving each a single, fully accountable team, which Gustavsson described as Spotify's "very strong notion of software ownership."